**Why did `terraform destroy` fail on my `anthropic_beta_external_storage`, and why is it still in state?**

Most likely the storage is in use, and the Anthropic API refuses to delete External Storage in that condition. When the API refuses, the destroy fails with the API's own message, and Terraform keeps the storage in its state rather than dropping it. The same thing happens with any change that replaces the resource, since a replacement destroys the old storage first. In the Anthropic Terraform provider, changing `provider_config` or `user_profile_id` on `anthropic_beta_external_storage` is such a change, so editing either on in-use storage fails in this way too.